A freelance developer named Tomás is connecting a client's support dashboard to Zoom Phone. He has created an app with Zoom but does not know which two values his code must have in order to identify the app and obtain tokens.

According to the Zoom Phone environment variable reference in the Zoom plugin for Claude, both of these are required:

```
ZOOM_CLIENT_ID=
ZOOM_CLIENT_SECRET=
```

`ZOOM_CLIENT_ID` is the OAuth app identity for Phone APIs, so it tells Zoom which app is calling. `ZOOM_CLIENT_SECRET` is used for OAuth token exchange, the step in which the app obtains its tokens.

Tomás finds both values in one place. In Zoom Marketplace he opens his General OAuth app, goes to App Credentials, and copies the two values into his `.env` file. The same reference says to keep OAuth secrets server-side only, so the client secret stays out of the dashboard's browser code.